**Worked example: an invoice review with the Kolena connector for Claude**

Consider an accounts team that reviews incoming invoices by hand, one file at a time. Kolena, a connector in the Claude marketplace, is built for this kind of repeated review.

The team begins by describing its review in natural language, setting out the fields, the checks and the judgment calls. According to Kolena's listing, Kolena codifies these into a Kolena Agent, which applies the same rules to every invoice that arrives afterwards. Leases and filings are the listing's other examples of documents handled this way.

For the Agent itself, the connector has four tools: `kolena_create_agent`, `kolena_get_agent`, `kolena_list_agents` and `kolena_update_agent`. Folders have three: `kolena_create_folder`, `kolena_list_folders` and `kolena_update_folder`.

Documents and runs are covered by five further tools. One concerns uploads, `kolena_create_upload_target`. The other four concern runs: `kolena_get_run`, `kolena_list_runs`, `kolena_list_run_results` and `kolena_download_run_documents`.

Once the Agent exists, someone on the team can put a question such as "which invoices weren't approved last week, and why," the example Kolena itself gives. The listing says the reply is the answer the workflow exists to produce, with each item traced to the page it came from. It names three kinds of result: exceptions to chase, renewal dates, and figures that feed the user's model.